An on-call engineer at a media company spots a steady pattern of refused connections in the log of an internal MCP server, each followed by a successful one from the same laptop. A second server, which answers 401 to clients without a certificate, never receives a certificate at all.

Both patterns come from how Claude Desktop on 3P connects to a server in `managedMcpServers` that requires a TLS client certificate (mutual TLS). Each time, it first connects without a certificate, which produces the refused entries. It connects again with the certificate if the server rejects the TLS handshake, resets the connection, or answers HTTP 400, 403, 495, or 496.

After any other answer, HTTP 401 included, Claude Desktop doesn't present the certificate. The second server should be changed to reject the handshake or answer HTTP 403 when no certificate arrives.